**Briefing: Anthropic's October 2024 prompt tools for the developer console**

On October 14, 2024, Anthropic added tools to the Anthropic Console, its developer console, that let users improve prompts and manage examples without leaving the Console. The stated aim was to make prompt engineering best practices easier to apply and to help developers build more reliable AI applications.

*The problem addressed.* Anthropic gave a two-part argument. The quality of a prompt has a significant effect on how well a model's responses succeed at a task. Yet the practices that produce good prompts take time to put in place, and they often differ from one model provider to another.

*The main tool.* The prompt improver takes a prompt that a developer already has and uses Claude to refine it automatically with advanced prompt engineering techniques. Anthropic called it ideal for two situations: adapting a prompt first written for a different AI model, and optimizing a prompt written by hand.

*How it changes a prompt.* The improver applies five methods:

1. Chain-of-thought reasoning
2. Example standardization
3. Example enrichment
4. Rewriting
5. Prefill addition

*Availability.* At the time of the announcement, three features were open to all users of the Anthropic Console: the prompt improver, example management, and ideal outputs, an optional column in the Console's prompt evaluator that supports grading.